**What to ask Claude Cowork for when you need an incident review for customers**

A first-cut postmortem with a rebuilt timeline, a count of affected customers, a duration and recommended remediation owners can come from one request in Claude Cowork. The request tells Claude to gather four things: the war-room thread, tickets from the impact window, deploys from the prior 24 hours and direct customer quotes. It also says the draft should be written in the team's own template. The example prompt for this job opens by stating the audience and the incident ID: "Draft the customer-facing incident review for INC-4417."